`content_block_start`, `content_block_delta` and `content_block_stop` are the three event types that deliver a `tool_use` block, the content block for a tool call, in a streamed Messages API response. One `content_block_start` event opens the block, one or more `content_block_delta` events fill it, and one `content_block_stop` event closes it. Every one of them carries the block's `index`. A filling event and the closing event for block 0 look like this:

```json
{"type": "content_block_delta", "index": 0,
 "delta": {"type": "input_json_delta", "partial_json": "026-0142\"}"}}
{"type": "content_block_stop", "index": 0}
```